**Q: My installed plugin is `hello@example-marketplace` and my local one is `hello-plugin`. The names differ, so why did the local one replace it?**

Claude Code resolves plugin name conflicts by comparing manifest names, not the id you installed under. If the manifest of `hello@example-marketplace` contains this, the two plugins share a name:

```json
"name": "hello-plugin"
```

In a terminal session, an enabled `--plugin-dir` plugin outranks an installed marketplace plugin, so your local `hello-plugin` replaces it. To stop the local copy from shadowing the marketplace one, disable it in any settings file:

```json
"enabledPlugins": {"hello-plugin@inline": false}
```